The old greenhouse sensor gateway at a plant nursery is being unplugged on Friday, and the agent that read humidity data from it no longer needs a way in. The developer wants a short checklist for closing that way in.

On Claude Platform the agent reached the gateway's private MCP server through an MCP tunnel, a research preview feature. Closing it is called archiving, and it is done in the Claude Console:

1. Open the MCP tunnels page at `platform.claude.com/workspaces/default/resources/mcp-tunnels`.
2. In the sidebar workspace picker, choose the workspace that holds the tunnel.
3. Open the row menu for that tunnel.
4. Select **Archive**.

The person doing this needs the admin role in the organization. Archiving is permanent and stops the tunnel from accepting connections right away, so it is worth checking the tunnel's name before the last step.